**A teammate suggested `/v1/organizations/cost_report` for our Claude Enterprise spend tracker. Good idea?**

No. Neither `/v1/organizations/cost_report` nor `/v1/organizations/usage_report/messages` is available to Claude Enterprise organizations. Use the beta Usage and Cost Analytics API instead: `GET /v1/organizations/analytics/cost` for cost and `GET /v1/organizations/analytics/usage` for tokens, with a key that has the `read:analytics` scope.

If you have saved figures from an older integration that called `usage_report/messages`, expect a possible gap when comparing. That legacy report leaves out usage from some Claude products, such as Cowork, text chats in Claude, and Claude Code in the terminal. The Analytics API counts that usage, so its totals can be higher for the same period.